**A member asked for a higher cap and I agree. Which call should my script make?**

*Both `/spend_limits` and `/approve` look like candidates.*

Use `POST /v1/organizations/spend_limit_increase_requests/{id}/approve`. In the Claude Enterprise Spend Limits API, that endpoint is how you resolve a pending increase request with approval.

The confusion is understandable, since approving writes the same per-user spend limit row that `POST /v1/organizations/spend_limits` writes. The difference lies in what happens to the request. Setting a limit directly does not transition a pending request, and a member with a pending request can't send a new one. As `POST` endpoints, both need an Enterprise Admin API key with the `write:spend_limits` scope.